FDA guidance is one of the references Claude uses when drafting a clinical trial protocol, and it calls for two checks from the user. The first is to ask Claude to link and quote the guidance it relies on, which lets the user compare it with the original. The second is to search the FDA's guidance independently, because Claude may miss relevant documents.